Nikhil, a contractor on a company laptop, isn't signed in to the company's organization. He logs in to his agency's Enterprise organization on claude.ai and opens Claude Code interactively in the terminal. The company's admin later finds that the laptop's hooks and deny rules weren't in effect, and Nikhil saw no prompt.

The laptop names only the company's Enterprise Admin Console organization in the `allowedAdminConsoleOrgUUIDs` managed setting. In an interactive terminal session, the server-managed settings of an organization that isn't in that list apply in place of the computer's managed settings, for example its hooks and deny rules. Claude Code asks the developer first only if those settings hold something that needs approval, such as hooks or environment variables, that the developer hasn't accepted before.

With Claude Code 2.1.337 and later, the session doesn't load the MCP servers that the agency's settings define.